The Batch API gives Claude Sonnet 5.5 requests a 50% discount, and the discount covers input and output alike. The model's base prices are $2 per million input tokens and $10 per million output tokens. After the reduction, batched input comes to $1 per million tokens and batched output comes to $5 per million tokens.